Marta, a graduate student in marine biology, opens a blank notebook. She wants Claude to read journal articles for her, but she has never called it from code and does not know what belongs in the first cells. The Anthropic Python SDK is the starting point, and the Claude Cookbook PDF summarization notebook, published on August 15, 2023, sets it up in a few lines. The first cell installs the package:

```python
%pip install anthropic
```

The next one imports the client class, creates an instance, and stores the model name:

```python
from anthropic import Anthropic

client = Anthropic()
MODEL_NAME = "claude-sonnet-5-5"
```

The `client` instance is created once and reused throughout the notebook. When Marta later sends an article to the Claude API, she calls `client.messages.create` and passes `model=MODEL_NAME` so that the request goes to `claude-sonnet-5-5`.